Marek built a Claude Code mod, an add-on that reacts to events through hooks, to add an extra check on tool calls in his game studio's repository. He only cares about calls that can change something, so he keeps a hand-written list of tool names that he believes merely look at things. The list is always slightly out of date.

Since Claude Code 2.1.304, released October 19, 2026, the event itself carries this information. That version added `e.isReadOnly` to a mod's `tool.check` event, and it is set when the tool call is read-only. Marek's `tool.check` hook can read `e.isReadOnly` and apply his extra check only to calls where it is not set, so the list of names can go. Teammates who use the mod can run `claude --version` to confirm that they have 2.1.304 or later.